**Q: Doesn't strict mode force every property into `required`? I've been avoiding it because some of my parameters are optional.**

Strict tool use on the Claude API lets a schema leave a property out of `required`. Here is the `input_schema` of a `get_weather` tool defined with `"strict": true`:

```json
{
  "type": "object",
  "properties": {
    "location": {"type": "string"},
    "unit": {"type": "string", "enum": ["celsius", "fahrenheit"]}
  },
  "required": ["location"],
  "additionalProperties": false
}
```

Only `location` is required. In an example request to `claude-opus-5-6` about the weather in San Francisco, the validated call, read in Python from `response.content[x].input`, is `{"location": "San Francisco, CA"}`. It has no `unit` field and still matches the schema, so your function should handle a missing `unit`. Schema conformance is guaranteed when the stop reason is `tool_use`.